**Claude Cookbook advisor example: a redacted delivery**

In the Claude Cookbook advisor example for Claude Managed Agents (beta), published July 23, 2026, the advice from the advisor (`claude-opus-5` in the printed roster) appeared as redacted on the client's event stream, meaning placeholder blocks of type `redacted` stood in for the text. The working model, which the notebook set to `claude-sonnet-5-5` by default, still reported that it had incorporated the advisor's feedback into its refunds API design. The turn ended with `stop_reason=end_turn` after one consultation.